**A user told me the Microsoft account picker "failed sometime this morning" in Claude Desktop on 3P and can't remember the message. Since the operating system handles that sign-in, I assume the app has no record of it?**

The app does keep a record. Claude Desktop on 3P's own log notes when a brokered Microsoft Entra sign-in was attempted and which error it returned, which gives you both the time and the error.

That log is separate from the diagnostics of the OS identity broker, the operating system's Microsoft sign-in component that shows the picker and issues the token. The broker logs outside the app: Web Account Manager events go to Event Viewer on Windows, and Intune Company Portal writes to the unified log on macOS.